A tool loop returns its result to Claude, and the next Messages API response has nothing in `content`. To diagnose it, check two things: whether the application adds a text block right after each tool result, and whether it resubmits a completed response without any new input. Both commonly lead Claude to treat the turn as complete. The outcome is a response of exactly 2–3 tokens whose `stop_reason` is `end_turn`.